**Code Review: Replacing a Hand-Written Tool Loop in Go**

*Change under review:* a Go service that calls the Claude API with one weather tool and manages the tool use conversation in its own loop. The loop has no approval step, custom logging or conditional execution.

**Comment 1: use the runner.** The Anthropic Go SDK ships `BetaToolRunner`, which handles this loop automatically through the `toolrunner` package. It is in beta, and it is recommended over a manual loop. Add `github.com/anthropics/anthropic-sdk-go/v2/toolrunner` beside the existing `github.com/anthropics/anthropic-sdk-go/v2` import.

**Comment 2: drop the hand-written schema.** Tags on the input struct produce it:

```go
type GetWeatherInput struct {
    City string `json:"city" jsonschema:"required,description=The city name"`
}
```

**Comment 3: build the tool from the handler.** Call `toolrunner.NewBetaToolFromJSONSchema(name, description, handler)` and check the error returned with the tool. The handler's signature must take the tagged struct:

```go
func(ctx context.Context, input GetWeatherInput) (anthropic.BetaToolResultBlockParamContentUnion, error)
```

**Comment 4: construct the runner.** With that tool stored in `weatherTool`, the request settings go inside `BetaMessageNewParams`. `MaxIterations` sits next to that field, one level up, in `anthropic.BetaToolRunnerParams`.

```go
runner := client.Beta.Messages.NewToolRunner(
    []anthropic.BetaTool{weatherTool},
    anthropic.BetaToolRunnerParams{
        BetaMessageNewParams: anthropic.BetaMessageNewParams{
            Model:     "claude-opus-5-6",
            MaxTokens: 16000,
            Messages: []anthropic.BetaMessageParam{
                anthropic.NewBetaUserMessage(anthropic.NewBetaTextBlock("What's the weather in Paris?")),
            },
        },
        MaxIterations: 5,
    },
)
```

*Verdict:* changes requested. Once the runner is in place, the custom loop can be deleted.